**Finding the conversations linked to a pull request**

When you know a pull request's number and want the Claude Code conversation connected with it, you can narrow the session picker to sessions linked to that pull request and choose from those. The Claude Code CLI flag that does this is `--from-pr`, followed by the number. For pull request 42, the command is:

```bash
claude --from-pr 42
```